**Fetching a single local session**

A caller who wants one particular local session, not a list of them, can request it by its ID through Anthropic's Compliance API. Local sessions are those run by a user in a Claude app, on the user's own computer, under an organization account sign-in. The ID fills the `{local_session_id}` placeholder at the end of the path, and the method is GET:

```
GET /v1/compliance/apps/sessions/local/{local_session_id}
```